A hotel chain's booking-support agents sit behind a reverse proxy that permits only listed URL paths. The list was written long ago and contains `/cma-onprem/`. A network engineer preparing the upgrade from 0.16.0 notices the newer name and drafts a find-and-replace across the proxy configuration.

Replacing the paths would break things that still work. When upgrading self-hosted Claude Managed Agents from 0.16.0 or earlier, the new release calls `/cma-server/` paths, so requests to it can fail if a proxy or firewall has rules only for `/cma-onprem/`. The older paths remain in use as well: old sandboxes and the console on the server still rely on them.

The engineer therefore copies each `/cma-onprem/` rule into a matching `/cma-server/` rule and leaves the originals in place. The proxy ends up with both sets of rules.